Box's model routing in the Box Agent flips a common pattern in which the larger model acts as planner and a smaller model acts as executor. In Box's setup, Claude Sonnet typically handles the request, the search and the context, and file generation often goes to the more capable Claude Opus; Anthropic's Box case study gives no version numbers. The study explains that this matches where the difficulty sits: orchestrating over Box content is well-bounded, while producing a document that looks right demands more from the model.